The Claude Admin API, which manages organization members, workspaces, invites, and API keys programmatically, comes with several recommended practices. Give workspaces and API keys meaningful names and descriptions. Audit member roles and permissions regularly. Archive unused workspaces, and delete pending invites that are no longer needed. For API keys, monitor usage, audit each key's `expires_at` field (when the key expires, or `null` for no expiration), and rotate keys periodically.